Seventy-two percent of healthcare and life sciences companies planned an agentic AI deployment within two years, yet the share that felt highly prepared to adopt the technology was only 34 percent. Both numbers come from Deloitte, which published them in its 2026 State of AI in the Life Sciences and Healthcare Industry report. Anthropic quotes them near the start of its Enterprise AI Transformation Guide for Life Sciences.